`platform_federation_rule_workspace_removed` is an activity type in the Claude Compliance API activity feed, which is read with `GET /v1/compliance/activities`. Its object is named `PlatformFederationRuleWorkspaceRemoved`, and it records that a federation rule was disabled for a workspace. A federation rule lets tokens from an OIDC federation issuer authenticate as a service account, a user or an OAuth app. Two string fields describe the change: `federation_rule_id` names the rule, and `workspace_id` is the tagged ID of the workspace the rule was disabled for.